Async tools add a step to reconnection in Claude Managed Agents (beta). The usual procedure is to open a new stream, list the event history, and tail live events while skipping those already seen. In a session with async tools, the client must also look through that history for tool calls still waiting for its answer, and answer them.